A junior analyst has been told to figure out which AI model should write blurbs for a publisher's back catalog. He has no idea what to test first or where the hard part will be.

Scribd, Inc.'s metadata project, described in Anthropic's case study, shows one starting sequence. It began with careful scoping and experimentation, led by John Strenio, a Data Scientist on Scribd's Applied Research team. “We started by testing language capabilities and summarization abilities across various models,” Strenio recalled. He also named a trouble spot: “One of the difficulties in that experimentation phase was evaluating the quality of the models and the prompts we were using.” Scribd's team dealt with the quality question through extensive human-led evaluations, and the company ultimately chose Claude to generate metadata, such as document descriptions.